# Questions and answers about adapting the starter Create Agent call

**What does a full request look like?** On the Claude API, a Managed Agents agent (beta) is created with a call in this pattern. The system prompt here is shortened for a sample research agent.

```bash
curl https://api.anthropic.com/v1/agents \
    -H 'Content-Type: application/json' \
    -H 'anthropic-version: 2026-10-21' \
    -H 'anthropic-beta: managed-agents-2026-04-01' \
    -H "Authorization: Bearer $ANTHROPIC_API_KEY" \
    -d '{
          "model": {"id": "claude-opus-5-5", "effort": "high", "speed": "standard"},
          "name": "My First Agent",
          "description": "A general-purpose starter agent.",
          "metadata": {"foo": "bar"},
          "multiagent": {"type": "multiagent_20261001", "workflows": {"type": "enabled"}},
          "system": "You are an agent that researches topics for the user.",
          "tools": [{"type": "agent_toolset_20260401"}]
        }'
```

**Where do my instructions for the agent go?** They belong in `system`, a string that holds the agent's system prompt.

**How do I tell my agents apart?** Replace the `name` and `description` values, which label the agent. For tags of your own, put key-value pairs in `metadata`; the starter call uses `{"foo": "bar"}`.

**Which part enables multiagent workflows?** The `multiagent` object does. Its `type` is `multiagent_20261001`, and the switch is an object rather than a boolean: `"workflows": {"type": "enabled"}`.

**Must the body change for Claude Platform on AWS or Google Cloud (Anthropic managed)?** The examples for those platforms reuse one JSON body unchanged, along with the same `anthropic-version` and `anthropic-beta` values. The URL, the authentication method and the means of naming the workspace are the parts to replace.